**`thread.SendStreaming(...)` in the C# SDK**

`thread.SendStreaming(...)` streams one turn through the C# helper for Claude API message threads, a beta feature (header `message-threads-2026-08-12`) that holds the conversation on the server so later requests carry only new messages. Calling the method doesn't send the request yet. The request goes out when your code starts to read the stream, for example in an `await foreach` loop:

```csharp
await foreach (var e in thread.SendStreaming(...))
{
    // the request went out when reading began
}
```